An energy-bill advisor pulls a year of meter readings through tools before it recommends a tariff. To decide how many tokens to allow per household, its developer logged the usage figure from the last response of each job. The numbers look suspiciously low.

Two things are missing for sizing a task budget, the beta Messages API feature (header `task-budgets-2026-03-13`) that gives Claude Opus 5.6 an advisory token total for an agentic loop. First, `usage.output_tokens` covers text, thinking and tool calls, and it has to be summed over every request in the loop. Second, the tool results appended between requests are added on top. In Python, where `responses` and `tool_result_token_counts` are the developer's own lists:

```python
task_total = sum(r.usage.output_tokens for r in responses)
task_total += sum(tool_result_token_counts)
```

These measurement runs are made without `task_budget` set.